**The flat assumed rate and what replaces it**

A flat assumed rate, one fixed price applied across all rows, is the wrong basis for cost in an eval of a Claude application. Each row's cost is instead its recorded tokens priced at the rates of the model that row actually used, with cache rates included. Spending on the LLM judge, the model that grades outputs, stays out of that figure. It is recorded separately in `judge_model` and `judge_usage`, where it can neither hide nor dampen differences between variants.